Does a project on Google Cloud get schema-following JSON from Claude whether the models are Anthropic managed or Google managed? Yes, both forms of Claude Models on Google Cloud offer it as a stable feature. The same is true on Microsoft Foundry, Claude Platform on AWS, Amazon Bedrock, Amazon Bedrock (bedrock-runtime) and the Claude API. The feature in question, which makes a response follow a JSON schema sent with the request, is structured outputs.